Rosalind, a marketing analyst, has unlocked her Mac's keychain and tried signing in to Claude Code twice more. The same message keeps coming back:

```text
Couldn't save your login. Some saved sign-ins can't be read from your Mac's keychain. Unlock it if it's locked, then try again. If it keeps failing, run /logout or claude auth logout, then log in again. Logging out also signs you out of MCP servers and plugins.
```

Claude Code couldn't save her claude.ai login to its credential store, so the login didn't complete. Unlocking the keychain and retrying comes first, and she has done that. Her next step is to log out, either with `/logout` inside Claude Code or with this command in her shell:

```bash
claude auth logout
```

Then she logs in again. Logging out has a side effect: it also signs her out of MCP servers and plugins.